`medium` effort is aimed at cost-sensitive use cases on Claude Opus 4.8, where the effort parameter reduces token usage at some cost to intelligence. Hard workloads at this level can show under-thinking. Two remedies exist, in a definite order. The first lever is to raise effort. Prompting for thinking directly is the option to use if you need finer control.